**What does `VectorDB.search` return, and how are results ranked?**

*Asking about the Python class in the Claude Cookbook's Contextual Retrieval guide. I also got a `ValueError` once and want to know why.*

In the September 2024 guide, `search(query, k=20)` embeds the query with Voyage AI's `voyage-2` model (or reuses a cached embedding), scores each stored chunk with a dot product, and keeps the k highest scores:

```python
if not self.embeddings:
    raise ValueError("No data loaded in the vector database.")
similarities = np.dot(self.embeddings, query_embedding)
top_indices = np.argsort(similarities)[::-1][:k]
```

The return value is a list of dictionaries, best match first. Each has `metadata`, holding the chunk's stored fields, and `similarity`, the score as a float. You get 20 results unless you pass a different `k`.

If your error read "No data loaded in the vector database.", you searched while the database was empty. Call `load_data` first.